**Do Claude models ever get switched off, or do new ones just pile up next to the old?** *I maintain a small summarizer on the Claude API and touch it maybe twice a year.*

Older models do go away. Anthropic retires them on a regular basis, as safer and more capable Claude models launch, so a project that you rarely open can end up depending on a model that is on its way out.

The place to check is the model deprecations page at https://platform.claude.com/docs/en/about-claude/model-deprecations. It shows every API deprecation and gives recommended replacements along with them. When you next open the summarizer, look for the model it uses on that page, and if you find it there, read the replacement that Anthropic recommends.